`result.result.error.error` is where the Anthropic Python SDK nests the API error for an `"errored"` result from the Claude API's Message Batches API. Its `type` determines the next step. The value `"invalid_request_error"` marks a validation error, so the request must be fixed before a retry. Other types are server errors, which are safe to retry. Here `result` is an item from `client.messages.batches.results(...)`.

```python
if result.result.type == "errored":
    api_error = result.result.error.error
    if api_error.type == "invalid_request_error":
        print(f"[{result.custom_id}] Validation error - fix request and retry")
    else:
        print(f"[{result.custom_id}] Server error - safe to retry")
```